**Q: Old tool output is piling up in my Claude conversation history. How do I drop it, and how do I check a message's size before sending?**

For the first problem, use context editing in the Messages API. It clears selected content from the conversation history as that history grows, with old tool results and old thinking blocks as typical targets. This differs from compaction, which summarizes older context.

For the second, Claude Platform offers token counting. It counts the tokens in a message before you send that message to Claude, so you know its size ahead of time.